**What's the safe order of steps for moving our Google Cloud bucket onto Anthropic's current Terraform file?**

Do this when **Test setup** or the activate request says your customer-owned storage bucket (Enterprise Frontier Safeguards, beta) comes from an earlier setup template:

1. Add any new Anthropic accounts wherever you listed them before.
2. In the Claude Console, click **Finish setup**, enter your project's ID, and download the file over the old one in your folder.
3. Run `terraform init`, then your apply command with unchanged values.
4. Wait 10 minutes, then click **Test setup** or activate again through the Admin API.

Read the plan in step 3. If it fails, or would destroy or replace anything, answer `no` and contact your Anthropic account team.